**Q: How do I get Claude to use our agency's colors and fonts in the decks it makes? We're on Claude Desktop in Claude for Government.**

Add a design system on your computer. That is how you give Claude your brand's colors and type to use in what it makes with Design and Slides, the feature for creating designs (such as mockups, posters, and web pages) and slide decks in Claude Desktop for Claude for Government. It applies whether you're asking for a poster or a deck. Design and Slides are in beta, they stay off until your administrators turn them on, and they require Claude Desktop 6.6395.0 or later.